Check who owns the API key when sandbox code gets a 404 while downloading or uploading a file. That status is the error for a key belonging to an organization other than the session's, and the remaining Files API requests answer such a key with 403. Both responses are part of the Claude API restrictions on `limited` cloud sandboxes in the Claude Managed Agents beta, which phase them in starting December 14, 2026.